Chats belonging to a user who is removed from a Claude Team or Enterprise organization are no longer accessible to the remaining members. That includes chat snapshots the user shared with the organization. Opening one of the shared chat URLs shows: "Conversation not found. The requested conversation either doesn't exist or you don't have permission to access it." The removed user's data is still included in data exports run by the Primary Owner.